**A proxy that rejects anything unfamiliar**

A food wholesaler runs an order-entry agent on a self-hosted Claude Managed Agents server. The team kept the default provider and set `ANTHROPIC_BASE_URL` to its model gateway, a proxy that accepts the same requests as the Claude API. The gateway allows only a fixed list of request fields and headers, and since the switch no turn has succeeded. Its log shows that it refuses the part of the request related to model fallback.

A gateway named in `ANTHROPIC_BASE_URL` might reject the server-side fallback field or header. When every turn fails for that reason, set `inference.model_fallback` to `false` in the server's settings file:

```yaml
inference:
  model_fallback: false
```

Restart the servers after the change and run a turn again. This setting addresses only that rejection, so confirm the cause before applying it.